**Pairing session: setting up a hillclimb report for a support bot**

*Two engineers are configuring the `report.html` for a hillclimb eval, whose renderer reads a `hillclimb/v2` `state.json` produced by the built-in adapter.*

**Ines:** The report shows six runtime columns and I never asked for any.

**Tom:** Those appear when `perf_fields` is missing. The defaults are `cost_usd`, `in_tokens`, `out_tokens`, `web_searches`, `tool_calls` and `latency_s`.

**Ines:** Our bot never searches the web. Do I need my own adapter to trim the list?

**Tom:** No. Write `.claude/hillclimb/<flow>/_state.json`. When that file has `perf_fields` or `metrics`, the built-in adapter passes them along. A perf field is `{ id, label?, unit? }`.

```json
{
  "perf_fields": [
    { "id": "cost_usd", "label": "Cost" },
    { "id": "latency_s", "label": "Latency", "unit": "s" }
  ],
  "metrics": [
    { "id": "empathy", "kind": "judge", "scale": 5 },
    { "id": "handoffs", "kind": "float", "scale": 100, "better": "lower" }
  ]
}
```

**Ines:** Why `judge` for empathy?

**Tom:** It's still a float score, but every rep, meaning every repeated run of a case, comes with an `explanation`. Left alone, its `scale` would be 10.

**Ines:** Our rubric tops out at 5.

**Tom:** That's why I wrote it in. `scale` is the upper bound of the raw range, and any bound other than the kind's default has to be stated. The handoff score runs to 100, so it gets the same treatment.

**Ines:** And `better`?

**Tom:** It sets how deltas are coloured and assumes `"higher"`. We want fewer handoffs, so that metric says `"lower"`.